**Q: Does Redacta just delete names and numbers from the text?**

No. The Redacta plugin, listed on the Claude marketplace, replaces patient identifiers and personal data with labelled tokens, which are placeholders that stand where the original values were. A name, date of birth or postcode is substituted instead of simply being cut out. Redacta's listing gives the purpose of this substitution as being "so text can be safely shared or processed by AI", and that safety claim is the listing's own. The listing also describes the replacement as fully reversible via a token map, so the original identifiers can be restored later.